**Q: I've got my meeting service object in the Zoom Meeting SDK on Windows, but I'm lost on how to reach chat, audio or the participants. Where do those live?**

They sit behind feature controllers that `IMeetingService` hands out. The Windows Meeting SDK reference in the partner-built Zoom plugin, in Anthropic's knowledge-work-plugins repository, lists five getters, each returning a pointer to the matching interface:

- `GetMeetingVideoController()` returns `IMeetingVideoController*` for video control.
- `GetMeetingAudioController()` returns `IMeetingAudioController*` for audio control.
- `GetMeetingRecordingController()` returns `IMeetingRecordingController*` for recording control.
- `GetMeetingParticipantsController()` returns `IMeetingParticipantsController*` for participants.
- `GetMeetingChatController()` returns `IMeetingChatController*` for chat control.

The plugin's raw recording example fetches its controller like this, then checks the pointer for null before using it:

```cpp
IMeetingRecordingController* recordCtrl =
    meetingService->GetMeetingRecordingController();
```